**`run_test_case(test_case)`**

`run_test_case(test_case)` is the Python function that runs and grades a single test case in the evaluation pipeline of the Claude Academy course "Building with the Claude API". It first calls `run_prompt`, the pipeline function that merges the test case with the prompt template and returns Claude's output. It then assigns a score and returns a dictionary with the keys `output`, `test_case` and `score`. In this version the score is a hardcoded 10, a placeholder that real grading logic has to replace.

```python
def run_test_case(test_case):
    output = run_prompt(test_case)
    # TODO - Grading
    score = 10
    return {"output": output, "test_case": test_case, "score": score}
```